**Deciding the audience and outcome of a submission**

A submitter's proposal for how a skill or plugin should be offered is only a starting point. In a Claude organization on a Team or Enterprise plan, the reviewer finds that proposal preselected and may replace it, and also picks whether the whole organization or particular groups receive the item. When the item is ready for the library, the reviewer clicks "Approve." When it needs more work, the reviewer leaves the author a note through "Request changes."